**The cleanup step after a plugin goes organization-wide**

Ending a pilot is incomplete if only the organization-wide value changes. Members of the pilot group keep whatever their group was given, because the Plugins API for Claude Enterprise lets a group's value override the organization's instead of combining the two. A forgotten `available` on the group leaves those people on `available`. After the organization-wide value is in place, bring the group back in line by calling `DELETE /v1/organizations/plugins/{plugin_id}/installation_settings/{target}` with the group's ID as `{target}`.